A strategy consultant has to show a client who its rivals are and where it stands among them. His team also has a house method for these studies that he would like Claude to follow in future.

Both needs are covered by the financial-analysis plugin in Anthropic's Claude for Financial Services. The competitive-analysis skill handles competitive landscape and market positioning, and he starts it with a slash command of the same name:

```
/competitive-analysis
```

For the house method, the plugin includes skill-creator, a guide for creating new skills. A skill in this repository holds domain expertise, conventions and step-by-step methods that Claude draws on automatically when relevant. The skill-creator guide has no slash command, so he won't find a matching action to type.